Numbers and names in a deliverable can be taken directly from an organization's systems of record, including Google Drive, Excel, PowerPoint, Slack and Teams. Anthropic's deployment guide ties that direct pull to its quality claim, which is that the output is finished work and not a draft awaiting another pass. A competitive teardown that cites its sources and a financial model whose formulas tie are two of the cases it gives for Claude Cowork.